**CMEK keys in the `ant` CLI?**

*Trying to register a customer-managed encryption key. Most org resources have an `ant beta:organization:...` command, so I assumed this one does too. What's it called?*

No `ant` CLI command is listed for this resource, so go through an SDK or REST. Claude's Admin API handles customer-managed encryption keys (CMEK) as external keys, at `/v1/organizations/external_keys`. In the Python SDK the accessor is `client.beta.organization.external_keys`, and it has two methods, `create` and `validate`. TypeScript spells the sub-resource `externalKeys`.

Connecting a key to a workspace happens on the workspace resource, using the key's `ekey_...` ID:

```python
client.beta.organization.workspaces.update("<workspace-id>", external_key_id="ekey_...")
```

If you use curl against the REST path, include an `anthropic-version` header on every request.